Retiring a subagent thread in a Claude Managed Agents (beta) multiagent session takes a different path depending on its state. A running thread has to receive `user.interrupt` first. One that is waiting for a tool approval or a custom tool result, in `requires_action`, already counts as idle and needs no such step. A thread inside a dynamic workflow run cannot be retired for as long as that run is open. These cases define the archive operation, which accepts idle threads only.